**Q: An approval request I hadn't answered got closed when our session hit its budget. The thread was only running some long MCP jobs. Why did I lose it?**

Those jobs were probably MCP Tasks, meaning calls that an MCP server runs beyond the usual MCP tool time limit. Claude Managed Agents (beta, header `managed-agents-2026-04-01`) handles them differently at the cap of a session budget.

In a session with async tools, open calls can normally continue at the cap. But if MCP Tasks are the only calls running on a thread, the server cancels them and ends the scripts that they belong to. It then closes every open call of those scripts, and calls that wait on you are included. If your unanswered request came from one of those scripts, that rule closed it.